No single token figure describes a given text across all Claude models. The count is shaped by the tokenizer of the model in use, by the language of the text, and by the kind of content it holds. A developer who needs the number for a particular request on a particular model gets it by supplying that model's ID to Token counting on the Claude API.